# Practice set: diagnose the Claude API 400

Each case ends in a 400 `invalid_request_error`. Find the cause before reading the answer.

**1. A team sends `thinking: {type: "disabled"}` to Claude Opus 4.8 without trouble, then points the same request at Claude Fable 5.1.**
Claude Opus 4.8 and Claude Opus 4.7 accept `disabled`, but Claude Fable 5/5.1/5.2 do not. The `thinking` parameter should be left out entirely.

**2. With `thinking` gone, Claude Fable 5.1 still rejects even a one-line request. The organization's retention is set to under 30 days.**
The body is fine. An organization on zero data retention (ZDR), or on retention below 30 days, gets a 400 on every request to Claude Fable 5/5.1/5.2, Claude Mythos 5/5.1/5.2 and, unless authorized, Claude Opus 5.6. The team uses a model without that requirement, such as `claude-opus-5-5`, unless it chooses to turn retention on.

**3. The message reads `block_binding: Extra inputs are not permitted`.**
The request includes `thinking.block_binding` but lacks the `thinking-binding-controls-2026-08-01` beta header. Add the header where the controls beta is offered. Elsewhere, delete `block_binding` and use strip-and-retry, which means removing the affected thinking blocks from the history and resending.

**4. A script written for Claude Haiku 4.5 ends `messages` with an assistant prefill (a trailing assistant turn), sets `budget_tokens` and changes `top_p` from its default. It now targets Claude Haiku 5.5.**
All three are rejected by Claude Haiku 5.5. Finish `messages` with a user turn and use structured outputs, switch to `thinking: {type: "adaptive"}` together with `output_config.effort`, and remove the sampling parameters.